**Our dependency list has Anthropic's Ruby gem down as MIT-licensed. Is that entry still correct?**

It is out of date for the project as a whole. The Anthropic SDK for Ruby, the `anthropic` gem, is licensed under the Apache License, Version 2.0, having changed over from the MIT License. Two things stay under MIT: versions that were released before the change, and third-party contributions that were merged before it. So your entry still holds if you depend on one of those earlier releases. The repository carries both texts, with the Apache terms in `LICENSE` and the MIT terms in `LICENSE-MIT`.